**Q: I just edited one of my Claude Code plugins on disk. Do I have to quit and start a new session to see the change?**

No. Type `/reload-plugins` inside the running Claude Code session, and it applies pending plugin changes without a restart:

```text
/reload-plugins [--force]
```

"Pending changes" means any plugin you installed, updated, enabled, disabled, or edited on disk since the session started, so your edit qualifies. The optional `--force` flag applies the reload even when doing so would invalidate the prompt cache.

One exception applies in sessions without an interactive terminal, such as the desktop app or `claude -p` (supported from v2.1.260): there the reload doesn't connect or disconnect plugin MCP servers, and those changes take effect in your next session.